**We don't have Claude Enterprise. Does that rule out trying the Compliance API at all? I only care about the event log for now.**

You can try it. Testing just the Activity Feed, the Compliance API's log of organization events, doesn't call for a Claude Enterprise organization.

Use a standalone Claude Console test organization that is eligible for the feature. An organization admin enables the Compliance API there, then creates a new Admin API key and queries the feed with it. Order matters: the key carries the `read:compliance_activities` scope only if it is created while the Compliance API is enabled.

This setup covers the feed alone. The chat, file, project, and session endpoints need a Claude Enterprise organization and a Compliance Access Key.